A one-time job may call for other tools, skills or MCP servers than a Claude Managed Agents agent normally carries, or for another model or system prompt. Such a change can be confined to a single session and declared in the request that creates it. The `agent` field then holds the agent's `id`, an optional `version`, the settings to override, and `type: "agent_with_overrides"`. Here a TypeScript caller combines a specific version with a new prompt:

```ts
await client.beta.sessions.create({
  agent: {
    type: "agent_with_overrides",
    id: agent.id,
    version: agent.version,
    system: "You write unit tests.",
  },
  environment_id: environmentId,
});
```